Marek runs build scripts on a Windows workstation with a tools folder directly under `C:\` and a second drive full of datasets. He limits his sandboxed scripts to one project folder and wonders whether they could still overwrite files in those other places.

Anthropic Sandbox Runtime (srt), whose Windows support is in alpha, runs commands as a separate sandbox account. That account is a member of `BUILTIN\Users`, so an ordinary token for it could write wherever `Users` or `Authenticated Users` hold write access, whatever `filesystem.allowWrite` says. Such places include directories created under `C:\`, trees on data drives and `PATH` directories outside `Program Files`.

For this reason srt runs the sandboxed process under a write-restricted token, under which those group-held write rights do not apply. Marek's scripts cannot use a `Users` write permission on his tools folder or data drive.